**Raw recording in the Zoom plugin for Claude**

The Zoom plugin is a partner-built Claude plugin in Anthropic's knowledge-work-plugins GitHub repository, meant for planning, building and debugging Zoom integrations. Among the use-case guides under its general skill is one titled "Raw Recording". It covers access to raw audio and video data from Zoom meetings and sessions for custom processing.

Raw recording, as the guide defines it, means capturing unprocessed audio and video frames directly from the Zoom SDK. A developer who has those frames can build custom recording solutions, AI processing and media pipelines. The guide names four common uses: meeting bots for transcription, custom recording pipelines, AI/ML processing such as sentiment analysis and summarization, and media archival solutions.

Support is not equal on every platform. The guide sorts platforms into three levels. The desktop systems, Linux, Windows and macOS, have "Primary" support. The two mobile systems, iOS and Android, have "Light" support. On all five of these platforms the SDKs listed are the Zoom Meeting SDK and the Zoom Video SDK.

Web is the third case, and it has no native SDK support for raw recording. A developer who wants browser-based recording has to use a third-party browser recording solution. The guide marks one further step as important: the developer must call the recording API so that the "This meeting is being recorded" notification is triggered for compliance.